# Decision guide: which Claude Academy course should a developer take?

Claude Academy (academy.claude.com) has several courses for developers. The right one depends on what you are building and where you reach Claude.

**You want Claude inside your own product and have never called the API.** Take "Claude Platform 101". It begins at the first API call and runs 13 lessons and 1 quiz in 1.5 hours.

**You want full coverage of the Claude API.** "Building with the Claude API" is the long option at 67 lessons, 8 quizzes and 9 hours. It spans prompting, tool use, RAG (retrieval-augmented generation), agents, MCP (Model Context Protocol) and production patterns.

**Your team works on Google Cloud.** "Claude on Google Cloud" (66 lessons, 9 quizzes, 8.5 hours) teaches working with Anthropic models through Google Cloud's Agent Platform, including setup, prompting, tool use, RAG, agents and production deployment patterns.

**Your team works on AWS.** "Claude with Amazon Bedrock" (65 lessons, 8 quizzes, 8 hours) is about integrating and deploying Claude through Amazon Bedrock: API implementation, tool use, RAG pipelines, agents and production-ready applications.

**You want help working on your codebase, rather than Claude inside a product.** That is Claude Code. "Claude Code 101" (12 lessons, 1 quiz, 1.5 hours) teaches using it on your codebase. "Claude Code in action" (9 lessons, 1 quiz, 1 hour) is for long, hands-off sessions, which you learn to steer, configure, automate and verify.

**You cannot decide which model or prompt to use.** "Introduction to evals" (4 lessons, 1 quiz, 1 hour) has you build a small eval, meaning an evaluation, on your own data, so that you pick a Claude model and prompt from evidence.